**When to use MCP tools**

Tools, the model-controlled primitive of a Model Context Protocol (MCP) server, are the right choice when you want to give Claude additional capabilities. A tool is a function that Claude decides to call and whose result Claude uses directly. A JavaScript execution tool, for instance, lets Claude run code to produce an answer. MCP's other two core primitives serve different parties: resources serve the app and prompts serve users.